**Q: Does every bad status on a ZDR customer mean I remove their mark? I'm coding handlers for `rejected` and for a drop back to `pending`.**

The two cases differ. For an end customer you marked who gets zero data retention (ZDR) on Claude Platform, read `programs.efs.status`, which ZDR shares with Enterprise Frontier Safeguards (EFS).

- **`rejected`:** Stop ZDR, remove the customer's mark, and treat them as a customer without EFS, whose requests go through the workspace without EFS.
- **`pending` after it was `active`:** Stop ZDR. Removing the mark isn't part of this step.

In both handlers, stopping ZDR means moving the customer's requests for models under your ZDR terms to 30-day retention.